A `passthrough` user profile on Claude Platform represents a company that buys API access from a vendor. Such a company can't get zero data retention (ZDR) through the path in which a vendor's customers ("end customers") apply to Anthropic directly for ZDR on Covered Models. That application is for companies that use the vendor's product for their own internal business use.